Diagnosing a failed or timed-out connection between a PHP application and the Claude API means looking at the exception that lies beneath the one the Anthropic PHP SDK raised. Such an underlying exception may be absent, in which case the lookup gives `null`. To retrieve it, take the `Anthropic\Core\Exceptions\APIConnectionException` and call its `getPrevious()` method.